**New to this stack. Before I pull self-hosted Claude Managed Agents off Kubernetes, is there a backup checklist?**

Two things need saving. The first is session files. Every session loses its files in the uninstall, no matter how old it is, so copy out the ones you want.

The second matters if you plan to use an outside database again. Copy these values:

* The database password
* The encryption key
* Any earlier keys in `CMA_STORE__CREDENTIALS_ENCRYPTION_KEYS_RETIRING`

They're held in the `cma-server-db` and `cma-server-keys` Secrets, and the uninstall deletes the Secrets in the `cma` and `cma-server` namespaces. Check your server values file as well. With `earlierNames: true` set there, those two Secrets go by their earlier object names, so look those names up first.